A logistics company defines its dispatch agent for Claude Managed Agents in Terraform. One argument that the developer wants to set needs an extra beta header, and she is considering a small proxy that would add headers to the provider's requests.

The Anthropic Terraform provider covers this case in configuration. Every resource type with `beta_` in its name, such as `anthropic_beta_agent`, calls a beta API. When a beta header is needed on every call to that API, the provider sends it without being asked, so she has nothing to configure for the baseline.

For an additional header, such as one that only a single argument requires, she lists it in the resource type's `betas` argument. Not every type necessarily has `betas`, so she should check the type's reference page on the Terraform Registry, which lists its arguments and attributes.